**Q: I've run ML benchmarks for years, and new models usually just inch along the same path. Has any customer reported Claude Fable 5.1 taking an original approach to a problem?**

One has. A customer quoted on Anthropic's Claude Platform page said Claude Fable 5.1 set new best scores on its research suite. On one task, the customer said, the model "came up with a novel solution along a completely different axis than we'd seen from other models or from human researchers in the past." That solution took its results well above the previous plateau. The customer judged Fable 5.1 better at creative problem solving and at getting the "flash of insight" needed to solve a difficult problem. The novel-solution claim concerns a single task in that customer's suite.